The project tag endpoints on Claude Platform work with tags on claude.ai projects, and a request identifies its project by the claude.ai project ID. The feature has beta status, and its beta header is `ce-project-tags-2026-10-09`. Requests use an Admin API key. Both classic projects and projects in the new projects experience have IDs that these endpoints accept.